A spreadsheet add-on lets users name any columns they like, then asks Claude to fill them in as JSON. For each sheet it builds a fresh JSON output schema, the description of the required response shape used by structured outputs in the Claude API. As more users arrive, some calls fail with a 429.

The error code on those failures is `schema_compilation_rate_limit_exceeded`. It means the organization has used up its share of the time available to compile JSON output schemas.

There are two remedies: retry later, or send fewer different schemas. The add-on's developer does both. Failed calls go back in a queue for a later attempt, and the per-sheet schemas are replaced by one shared shape, a list of column-and-value pairs, which the add-on maps onto each user's columns afterward.